Kwame teaches online pottery classes and wants a Python script that saves each class recording from Zoom to disk. The API Architecture guide in the Zoom plugin's rest-api skill shows a pattern that requests the `download_url` with a Bearer token, follows redirects, streams the response, and writes it to a file in chunks of 8192 bytes:

```python
import requests

response = requests.get(
    download_url,
    headers={'Authorization': f'Bearer {access_token}'},
    allow_redirects=True,
    stream=True
)

with open('recording.mp4', 'wb') as f:
    for chunk in response.iter_content(chunk_size=8192):
        f.write(chunk)
```

His brother, who prefers JavaScript, would use the guide's Node.js version. It calls `fetch` with the same Authorization header and `redirect: 'follow'`, then reads the file with one call:

```javascript
const fileBuffer = await response.arrayBuffer();
```